**Can I count daily logins for my team from the Activity Feed? Our Console org is linked to a parent and has Enterprise Frontier Safeguards.**

That depends on the parent organization. Member sign-ins and group changes are activities that belong to the parent, which centralizes identity, SSO and SCIM for its linked organizations. While the parent's Compliance API is off, those activities aren't recorded, even for members of your linked Claude Console organization, and even though your own Compliance API is on through Enterprise Frontier Safeguards.

When the parent turns on the Compliance API, activity recording starts for every linked organization under it. Activity that wasn't captured while the API was off can't be recovered later, so sign-ins from before that point stay missing.